A paid Claude plan and Claude Console access are set up as two separate steps. Signing up for the paid plan brings enhanced chat features, such as more usage and priority access during high-traffic periods. Setting up access to the Claude Console, Anthropic's developer platform, covers API usage. A person interested in both enhanced chat and the Claude API needs to complete both steps.